Hana, a mobile developer, wants tests written and her changes reviewed from a single message, so she types this at the Claude Code terminal prompt:

```text
/write-tests /code-review
```

Her own test-writing skill loads, but `/code-review` isn't expanded. It arrives as the argument text for `/write-tests`.

Claude Code lets several skills be stacked at the start of one terminal message, but two kinds of skill end the stack. One is a skill that runs as a forked subagent, and the bundled `/code-review` is an example. The other is a skill whose arguments may begin with another command, such as the bundled `/loop`. When Claude Code meets either kind in a stacked position, it stops expanding, and that token plus the rest of the line becomes the arguments for the skills already expanded.

Hana can send `/code-review` as its own message.